# Configuration Review: A Claude Tag Rollout Plan

A teammate drafted four statements for rolling out Claude Tag, the Claude app in Slack. Each is reviewed below.

**"We'll point the channels at the environment on my account."**
Change this. An environment is the sandboxed compute configuration a session runs in, including its network access setting. Environments set for channels must be scoped to the organization, not to an individual account.

**"The API key gets loaded into the sandbox so Claude can send it."**
This misdescribes the mechanism. Agent Proxy, the network layer that injects credentials into Claude's outbound requests, adds the credential at the network boundary, outside the sandbox. It does so when a request matches the rules an admin set, so the plan should list those rules.

**"We need to deploy Agent Proxy ourselves."**
For Anthropic-hosted environments, Anthropic runs Agent Proxy. The proxy an organization runs in its own network is the self-hosted Agent Proxy, which is separate. The plan should state which of the two it means.

**"The cloud role is just another stored key."**
Adjust the wording. On the federated access pages and their console screens, the term is **connection**, meaning a gateway, cloud role, or authorization server that Claude reaches with a token instead of a stored key.

**Suggested addition.** The draft lists tools and repositories one by one. Group them into a bundle, a named set of connectors, repositories, allowed domains, plugins, and instructions that Claude uses for one kind of work, such as support triage.